**I assumed my API keys never leave our network because we host the Agent Proxy ourselves. One of our tools puts its key in a custom header. Is that right?**

No, not with the default settings. Before forwarding a Claude Code session's request, the self-hosted Agent Proxy sends Anthropic a check describing it. By default that check carries the whole query string and every header the proxy doesn't remove, each with its value. Cookies are included, and so are API keys sent in headers other than `Authorization`, so your tool's custom header value would be in the check.

Two kinds of headers are reported by name only: the session's `Authorization` header, and any headers you configure the proxy to strip. For those, Anthropic learns that the header was present but not what it contained.